**`cleanupPeriodDays` in Claude Code 2.1.117**

`cleanupPeriodDays` names the retention sweep in Claude Code, Anthropic's agentic coding tool. Version 2.1.117 widened that sweep so that, on top of what it covered before, it also takes in three more directories under `~/.claude/`, holding tasks, shell snapshots and backups:

```
~/.claude/tasks/
~/.claude/shell-snapshots/
~/.claude/backups/
```